**Q: Claude Haiku 5.5 pricing: one flat per-token rate, correct?**

No. Anthropic prices Claude Haiku 5.5 at two levels, and the length of the prompt decides which one applies. Tokens are the units in which input and output text are counted.

- Prompts under 100K tokens cost $0.10 per million input tokens and $0.50 per million output tokens.
- Prompts over 100K tokens cost $0.50 per million input tokens and $2.50 per million output tokens.

Both rates are five times higher for the longer prompts. As a worked example, an 80,000-token prompt with a 2,000-token reply falls under 100K tokens, so the input costs $0.008 and the output costs $0.001.